**Does a small integration need every building block?**

A freelance developer named Tomás is wrapping a bakery's ordering service so that Claude can check stock and place orders. He has read that the Model Context Protocol (MCP) offers three server-side primitives, and he worries that a server with only one of them is incomplete.

The `resources-and-prompts.md` reference of the `build-mcp-server` skill, part of the `mcp-server-dev` plugin in the anthropics/claude-plugins-official repository, says: "Most servers only need tools." Tools are the primitive that Claude decides when to call. The reference advises reaching for the other two, resources (data the host pulls into context) and prompts (templates users pick as slash commands or menu items), when the shape of the integration doesn't fit "Claude calls a function."

Checking stock and placing an order both fit "Claude calls a function", so Tomás can build tools alone.